**The `trigger` field on Claude API context edits**

`trigger` sets the input-token threshold at which a context edit fires. It has the form `{"type": "input_tokens", "value": N}` and is accepted by both `clear_tool_uses_20250919` (tool-result clearing) and `compact_20260112` (compaction into a summary). Because the field lives inside each edit, the two thresholds are separate numbers.

```python
"edits": [
    {"type": "clear_tool_uses_20250919",
     "trigger": {"type": "input_tokens", "value": 200_000}},
    {"type": "compact_20260112",
     "trigger": {"type": "input_tokens", "value": 180_000}},
]
```

This Python fragment uses the Claude Cookbook's demo values, which are not a production recommendation; that demo enabled the betas `context-management-2025-06-27` and `compact-2026-01-12`.